**Q: My pull request is already open. I made more edits, ran `/ship` again, and got "/ship didn't commit your uncommitted work". Why, and what now?**

Claude Code's `/ship` left your newer work off the open pull request. Causes include a public repository, auto-merge being turned on, and a merge or cherry-pick in progress.

Your next step depends on what the message contains. If it gives a `git push` line, commit the work yourself and then run that line. If it has no such line, run `/ship` again when the message says to. Keep in mind that a review covers your uncommitted work only when no watch (Claude's ongoing work on the pull request) can start.